The suggested rollout of tool context approaches for a high-volume agent on Claude Platform runs in this order:

1. Prompt caching, which lowers the cost of repeated tokens, is enabled on tool definitions from the start.
2. Tool search, which loads definitions on demand, is added at 10 or more tools or when baseline context usage becomes noticeable.
3. Context editing, which trims old `tool_result` blocks, is added when conversations run long enough that early results become irrelevant.
4. Programmatic tool calling, which runs calls as one script, is considered for repetitive chains of small calls.